Changing the folders used by a saved local or SSH environment in the Claude Desktop Code tab is done by editing the environment itself, because those folders come with it. A session running in the cloud works from repositories that you select, not from a folder. Outside these two cases, you tell Claude Code which folder to work in by clicking the project folder control beside the environment selector.